**Delete Code Artifact with curl**

Delete Code Artifact in the Claude Compliance API can be called from a shell with curl. The command below sends a `DELETE` for the ID in `$ARTIFACT_ID`, sets the `anthropic-version` header, and passes the compliance API key as a Bearer token in the `Authorization` header. It permanently deletes the Code Artifact and all its versions, with no way to undo it.

```bash
curl https://api.anthropic.com/v1/compliance/apps/code/artifacts/$ARTIFACT_ID \
    -X DELETE \
    -H 'anthropic-version: 2026-10-21' \
    -H "Authorization: Bearer $ANTHROPIC_COMPLIANCE_API_KEY"
```